**The output cap of `read_page`**

`read_page`, the browser toolset tool in the Claude Platform's beta Messages API that returns a page's accessibility tree, caps its output at 50,000 characters. When a read exceeds that cap, it should be narrowed in one of two ways: pass an element reference in `ref` to read only that subtree, or set a smaller `depth` to limit how deep the tree goes.

```json
{ "ref": "ref_7" }
```

```json
{ "depth": 5 }
```